**Adding a result to the trailing `user` message**

Adding is the action that async tools on the Claude Messages API call for when two conditions hold. The application left Claude's last response out of `messages`, and the `user` message now at the end contains no block for the call in question. The new `tool_result` is put into that message as an extra block. Its status makes no difference: a result with `status: "running"` and a final result are both added the same way. The message's other blocks stay as they are.